Reaching 400,000 people across all of PwC's offerings was the challenge named as the next step for the firm's use of Claude Code. The aim was to repeat the success seen in the US now that the idea was going global. PwC partner Ussama Baggili posed it to Anthropic as a question: "How do we take this across all of our offerings for our 400,000 people and repeat the success we are witnessing in the US?"